A failed join in a Zoom Video SDK app calls for checking whether the signature has expired and whether there is clock skew. "Confirm signature expiry and clock skew if joins fail" is the wording used by the partner-built Zoom plugin for Claude, in the video-sdk skill's checklist of recurring developer questions, "Forum-Derived Top Questions (Video SDK)".